The Post-hoc Analyzer is an agent in the skill-creator plugin, which is published in the anthropics/claude-plugins-official GitHub repository. Its definition lives at `plugins/skill-creator/skills/skill-creator/agents/analyzer.md`. The agent takes the results of a blind comparison, in which a comparator chose a winner between two skill outputs labelled A and B, and analyzes them. It has two jobs: explaining why the winning skill won, and producing suggestions for improvement.